Twelve models can return a declined request as an HTTP 200 response with `stop_reason: "refusal"` when called through the Messages API on the Claude API. They are Claude Haiku 5.5, Claude Sonnet 5.5, Claude Sonnet 5.6, Claude Opus 5, Claude Opus 5.5, Claude Opus 5.6, Claude Mythos 5, Claude Mythos 5.1, Claude Mythos 5.2, Claude Fable 5, Claude Fable 5.1, and Claude Fable 5.2. This behavior is known as a classifier refusal.